**Web-based Zoom Apps OAuth after the user authorizes**

Web-based OAuth, the flow used for a Zoom App's initial install, continues on the app's backend once the user has authorized. Zoom redirects to the app's redirect URI with two query values:

```
YOUR_REDIRECT_URI?code=AUTH_CODE&state=STATE
```

As laid out in the Zoom plugin's Zoom Apps SDK OAuth reference, the backend validates `state` and exchanges `code` for tokens. It then gets a deeplink, a URL that opens the app in Zoom, and redirects the user to the Zoom client.